**Log, scorecard and calendar: three records compared**

The thesis-tracker skill, part of the equity-research plugin in Anthropic's anthropics/financial-services repository, moves through five steps. Step 1 defines or loads an investment thesis and step 5 produces the output. Steps 2, 3 and 4 each keep a different record: the update log, the thesis scorecard and the catalyst calendar.

| Record | Step | One entry per | Fields |
|---|---|---|---|
| Update log | 2 | New data point or development | Date, Data point, Thesis impact, Action, Updated conviction |
| Thesis scorecard | 3 | Pillar (supporting argument) | Pillar, Original Expectation, Current Status, Trend |
| Catalyst calendar | 4 | Upcoming catalyst | Date, Event, Expected Impact, Notes |

**The log covers what has happened.** A data point might be an earnings beat, a management departure or a competitor move. Each entry says whether the change strengthens, weakens or neutralizes a specific pillar. It then picks an action from No change, Increase position, Trim and Exit, and rates conviction as High, Medium or Low.

**The scorecard shows where the thesis stands.** Claude maintains it as a running table that sets each pillar's original expectation beside its current status. In the skill's sample rows, the Trend column carries the labels Stable, Concerning and Watch.

**The calendar covers what is coming.** A catalyst, in the skill's definition, is an upcoming event that could prove or disprove the thesis. Earnings, product launches and regulatory decisions are its examples.